Amara's inventory script asks a Claude 3-era model for product data as JSON, and the parser breaks because the reply opens with a friendly sentence of introduction. Her workaround is a regular expression that hunts for the first brace. Prefilling is the technique that fits: she writes the beginning of Claude's response herself, and the model continues from there.

The evaluation output in the Claude Cookbook's retrieval augmented generation guide, published July 2, 2024 and written for Claude 3-era models, describes prefilling the response with this character:

```
{
```

With that opening brace in place, a Claude 3-era model skips the preamble and outputs JSON directly. The result is more concise and easier for programs to parse. This description dates from the Claude 3 era and covers those models.